**The `container` parameter: one choice, one requirement**

The `container` parameter names the code execution sandbox that a Claude API request should use in programmatic tool calling, where Claude's code calls your tools (`code_execution_20260120` or later). Usually it is your choice: an earlier ID keeps state, and leaving it out creates a new container for that request. It becomes mandatory while a programmatic tool call is waiting for your result, and the API rejects such a request without it. In the Python SDK, pass this argument to `client.messages.create`:

```python
container="container_xyz789",
```